Someone deciding what to review before finishing Teaching AI Fluency on Claude Academy should return to the course's assessment and assignment strategies, the Delegation-Diligence loop, the Description-Discernment loop, and the material on teaching the 4Ds. Those are the subjects that the course's final quiz revisits, and 80% or higher is needed to pass it.